Funds flow and post-closing obligations are driven by one signal: the certification that a deal's closing conditions have been satisfied, or a closing memo saying so. Because of that role, issuing either one carries legal consequences. This reasoning is given to non-lawyer users by Anthropic's claude-for-legal corporate-legal plugin, in the gate that its closing-checklist skill applies before such a certification.